On a workshop PC, a 3D printing queue manager written in Go sits next to a program that exposes printer controls over MCP (Model Context Protocol). The developer wants Claude to use those controls and first has to launch that program and talk to it.

For the Claude API Go SDK's tool runner (beta; it automates the tool use loop), the connection is made with the MCP Go SDK, imported as `mcpsdk`:

```go
import mcpsdk "github.com/modelcontextprotocol/go-sdk/mcp"

mcpClient := mcpsdk.NewClient(&mcpsdk.Implementation{Name: "my-app", Version: "1.0.0"}, nil)
session, err := mcpClient.Connect(ctx, &mcpsdk.CommandTransport{Command: exec.Command("mcp-server")}, nil)
if err != nil { log.Fatal(err) }
defer session.Close()
```

`NewClient` takes the app's name and version, and `Connect` opens a session using a `CommandTransport` built around the `mcp-server` command. The session must stay open until the runner is done, so the deferred `Close()` belongs in a function that lasts for the whole run.